A developer is writing a parser that has to handle responses for different kinds of Claude organizations. After testing only against a Claude Console organization, she runs it on a Claude Enterprise one and meets entries about arrangements with Anthropic that she never mapped.

Those entries are expected from the Compliance API endpoint for effective organization settings, `GET /v1/compliance/organizations/{organization_id}/settings`. For Claude Enterprise organizations it reports:

- the Claude Code zero data retention setting
- customer-managed encryption keys (CMEK)
- US-only inference
- the HIPAA configuration for Claude Code and Cowork
- the unified HIPAA configuration, `hipaa_full_configuration_enabled`

Each one states whether the arrangement is in place at the organization level, and a retention setting on an individual workspace is not reflected. The API zero data retention setting is a different entry, reported for Claude Console organizations.